Super Teacher, an AI tutoring platform for elementary schools that uses Claude, treats AI as a means to its mission, according to founder Tim Novikoff. "Our goal with AI is the same as our goal with everything: serving children with high quality private tutoring at home, and differentiated instruction in the classroom," he said in Anthropic's case study. He added, "AI is simply a tool to help us achieve this mission."